**Q: The collector address I was given accepts only gRPC. Should I just set `otlpProtocol` to `grpc` in Claude Desktop on 3P?**

No. In Claude Desktop on 3P (third-party deployments), choose `grpc` only when the collector also accepts OTLP/HTTP at the address in `otlpEndpoint`. With `grpc` selected, some exports, including the app's own events, still go over HTTP to that same endpoint.

Since your address is gRPC-only, keep `otlpProtocol` at its default, `http/protobuf`, and point `otlpEndpoint` at the collector's OTLP/HTTP receiver, which is usually on port 4318. `otlpProtocol` sets the transport for the OpenTelemetry exporters and `otlpEndpoint` sets where logs and metrics go; both exist since version 1.2581.0.